Claude Sonnet 5.5 charges the same as Claude Sonnet 5 on the Claude Platform for everything except cache reads, which cost half as much. A cache read is prompt content that a request reads back from the prompt cache. Sonnet 5.5 cache reads are priced at $0.10 USD per million tokens, down from the model's launch price of $0.20 USD. That figure is specific to Sonnet 5.5, because cache-read prices differ by model.